During code review for a museum audio-guide backend in Ruby, a teammate asks where the monitoring choices for Claude API calls are written down. The author would like them stated on the same line that builds the client, where a reviewer can see them.

The Anthropic Ruby SDK takes its OpenTelemetry tracing settings through the `open_telemetry:` option of `Anthropic::Client.new`. The option accepts a hash. Its keys include `tracer_provider:`, which names the OpenTelemetry tracer provider (for example `OpenTelemetry.tracer_provider`), and `traces:`, a nested hash holding trace settings such as `content_mode:`.

```ruby
client = Anthropic::Client.new(
  open_telemetry: {
    tracer_provider: OpenTelemetry.tracer_provider,
    traces: {content_mode: :content}
  }
)
```

The tracer provider itself is registered with an `OpenTelemetry::SDK.configure` block, and that registration must come before the first call that should be traced.